Meridian AI, a Claude marketplace plugin for querying deals, companies, documents and more, carries a statement about security in its listing: "Your firm’s data security and granular privacy settings remain intact." This is the listing's own claim, and it applies when a firm's Meridian data is accessed directly from Claude.